**We never ran design-space-explore, so I typed up our variant manifest by hand. I assume trade-study-report treats that as a second-best input?**

It does not. In the Claude for Manufacturing plugin, the trade-study-report skill regards a hand-authored manifest as a valid, complete input, not a fallback, when it carries this setting:

```yaml
cad_backend: none
```

That rule comes from the plugin's `shared/contracts/variant-manifest.md`. A variant manifest is the record that the design-space-explore skill produces and that trade-study-report reads scores from. You can also do without one. When no manifest from design-space-explore is available, the skill takes the trade study matrix and its design options from a document or from the conversation instead.